Seeing `relay authenticated` in the tunnel client's log shows that Anthropic accepted the connect token. Only a real tool call, though, proves that the domain and certificate of a Claude Enterprise MCP tunnel on Docker Compose are correct. Have an organization member sign in to the connector in claude.ai and ask Claude to use one of its tools. Success is a `200` or `202` response from your MCP server, logged at the time of that call in the `status` field of a `request completed` line from the stack's proxy, `mcp-proxy`.